A release manager, Ingrid, runs `main` as the default branch and `release-2` for patches. Both are guarded by classic branch protection rules. She put release-specific review instructions on `release-2`, yet pull requests into it are reviewed with the instructions from `main`.

Code Review judges protection differently by branch when it decides how to read `REVIEW.md`, the file of review-only instructions. The default branch counts as protected with either a classic branch protection rule or a ruleset. Any other branch counts only if it has a ruleset. Ingrid's `main` qualifies and her `release-2` doesn't.

Her fix is a ruleset on `release-2`. It must turn on **Restrict updates**, or **Require a pull request before merging** with at least one required approval. With the second rule on a non-default branch, it must also dismiss approvals on a new push or require approval of the last push.